A solo game developer already works inside Claude Code every day. He has read that Anthropic can host an agent for him, running its loop and tools on Anthropic's servers, and he would rather be walked through the first setup than piece it together from reference pages.

Claude Code includes a helper for this. Typing the following command starts a guided setup for Claude Managed Agents, Anthropic's hosted agent harness:

```
/claude-api managed-agents-onboard
```

The command has two parts, `/claude-api` and the argument `managed-agents-onboard`, and it is entered in Claude Code itself. It suits him because the guidance happens in the tool he already has open. The inventory file `cma-primitives.md` in Anthropic's launch-your-agent repository, refreshed on 2026-09-21, lists it as the in-Claude-Code helper for Managed Agents.